`catch ClaudeError.missingCredential` opens the recommended error-handling pattern for Claude for Foundation Models, the beta Swift package that runs Claude through Apple's Foundation Models framework (OS 27 betas). That clause is the place to prompt for a Developer API key. A second clause binds Apple's `LanguageModelError`, which covers rate limits, timeouts, guardrails, `.contextSizeExceeded` and decoding. The last clause is general and receives other `ClaudeError` cases, other API errors and transport errors.

```swift
do {
  let response = try await session.respond(to: prompt)
  print(response.content)
} catch ClaudeError.missingCredential {
  // Prompt for a Developer API key.
} catch let error as LanguageModelError {
  // Framework-shaped errors.
} catch {
  // Everything else.
}
```